A board-game publisher's rulebook translator runs on Claude Managed Agents, and its developer caches a flag called `regionOk` when each conversation opens. The code assumes that a processing location approved at the start stays approved.

That flag can go stale. The location setting is `inference_geo`, a pin inside the agent's `model` object that fixes which geography serves model requests:

```json
{"id": "claude-opus-5-6", "inference_geo": "us"}
```

The platform compares the pin with the workspace's allowlist, `allowed_inference_geos`, at three points: when the agent is saved, when a session (one stateful interaction with the agent) is created from it, and on every turn that the session serves.

The third check is the one that defeats the cache. If the allowlist is narrowed so that `"us"` is excluded, a session that has been translating happily refuses further turns. The application should therefore handle a refusal on any turn.